Running provisioning commands, building an image, calling models, and serving HTTPS each need something in place before Claude apps gateway is deployed on Google Cloud. Provisioning uses the `gcloud` CLI after `gcloud auth login`, against a GCP project where billing is enabled. The image build uses a local Docker installation. Model calls depend on Model Garden access to the Claude models your developers need. HTTPS depends on a TLS hostname, usually an internal DNS name that points at the load balancer. Only the GKE track requires `kubectl` and a cluster on the gateway's VPC.